A Mac tool for reviewing database migration scripts has two screens with different appetites. The audit screen should always think hard, and the chat screen needs extra depth only when a user flags one tricky question. Claude for Foundation Models (Swift, beta, OS 27 betas) has a control for each.

For the audit screen, `fixedEffort:` pins one Claude effort level on every request, here for Claude Opus 5.5:

```swift
ClaudeLanguageModel(name: .opus5_5, auth: auth, fixedEffort: .xhigh)
```

The chat screen leaves `fixedEffort:` off. The Foundation Models framework's named reasoning levels go no higher than high, so the flagged request passes a custom reasoning level, `.custom("xhigh")` or `.custom("max")`, which maps directly to the Claude effort of that name. Setting both on one model has a clear winner: `fixedEffort:` takes precedence over per-request reasoning hints. The level chosen must be one the model accepts.